**`file_expired` (Claude API, Download File)**

`file_expired` is the error code for an expired file on the Claude API's Download File endpoint, `GET /v1/files/{file_id}/content`. It comes with HTTP status 404 and appears in the response body as the value of `error.details.error_code`. The code means that the file's `expires_at` has passed, so the content of that file is no longer available.